**How to create a doc in Claude Docs**

A doc in Claude Docs is a rich-text document, with support for headings, tables, and multiple tabs, that Claude drafts and saves to your Claude account.

*Prepare the request.* State what the doc is for, who will read it, and what it should cover. "A two-page launch brief for our sales team covering pricing, timing, and the top three customer questions" gets you further than "a launch brief." If the content lives in a particular file or connected app, name it.

*Start from a conversation.* Any of these three routes works:

- Ask Claude for the doc in plain words.
- Begin your request with /docs.
- Select "Output" and then "Docs" from the message box.

*Or start from the Artifacts tab.*

1. Go to the Artifacts tab. If you see your library instead, open it and select "Artifacts" if tabs are showing.
2. Click "New" in the top right if the page shows no templates.
3. Pick a Docs template from the gallery.
4. Describe the doc you want.

*Open the result.* Every doc is saved in the Artifacts tab, so you can get back to it from any conversation. Docs can be requested in Claude on web and desktop, in the Claude app for iOS and Android, and in Claude Code. In the mobile app, you can ask for a doc, check back later, open it full screen from the Artifacts tab, and edit it. Claude Code can turn your current session into a spec, runbook, or readout; the doc opens in the side panel on desktop, while the terminal gives you a link to open it on the web.